**Q: Traces from Claude for Excel in our OpenTelemetry collector show `mcp_tool` and `unknown_tool`. Where are the real tool names?**

The Claude for M365 add-ins normalize tool names on the spans they send to a custom collector, even in standard setups where all span attributes are included. A tool from an MCP (Model Context Protocol) connector is recorded as the literal `mcp_tool` rather than its connector-specific name. Any other name that is not one of the add-in's own tools is recorded as `unknown_tool`. As a result, the tool name on a span does not tell one MCP connector tool from another. This applies to Claude for Excel, PowerPoint, Word, and Outlook.